**When blocking or staying silent isn't enough for a Claude Code hook**

A Claude Code command hook that signals only through its exit code has two options: block, using code 2, or say nothing. Some hooks need more, such as explicitly allowing an action or passing the decision up to the user. For that finer-grained control, the script finishes with exit code 0 and writes a JSON object on stdout, whose specific fields Claude Code interprets. This mechanism is called JSON output, and its blocking, allowing and escalating part is known as decision control.